To save time, a developer at a trampoline-park chain plans one IAM policy for everything: the web server that launches a party-booking agent and the agent's runs would both get an identical copy.

That plan doesn't match Claude Managed Agents on Amazon Bedrock, which is in beta. Two roles are involved. One signs the requests that the web server sends to Amazon Bedrock. The other is the role a session runs as, which comes from the agent's `execution_identity` unless the session names another role. The session's role needs different permissions from the signing role, so each gets its own policy.

Claude Managed Agents also has its own `bedrock:` IAM actions, so the policies should be written for this service. AWS's guide to Claude Managed Agents lists the permissions for both roles, and the developer can build the two policies from it.